At a mapping company, Tomasz maintains an MCP server where reading one large terrain resource takes minutes. He has seen call-now, fetch-later handling discussed for tool calls and is about to disguise the resource as a tool just to get it.

The design of SEP-1686 (Tasks), the Model Context Protocol proposal created 2025-10-20, makes that disguise unnecessary. Tasks, which let a client query a request's status and result by task ID, were designed as a generic request augmentation mechanism instead of a tool-specific or method-specific one, to maximize protocol simplicity and flexibility. Besides tool calls, `resources/read`, `prompts/get`, `sampling/createMessage` and any future request types can carry task metadata. Under this design Tomasz keeps the terrain data as a resource and supports task metadata on `resources/read`.

SEP-1686 records the experimental feature in the `2025-11-25` specification, so he should confirm requirements against the current specification.